**Q: How do I upload a skill programmatically on the Claude Developer Platform?**

Use the Skills API (`/v1/skills` endpoints) and send a POST request to `https://api.anthropic.com/v1/skills` with the required beta header. A skill is a set of custom instructions for Claude, defined in a SKILL.md file. Anthropic's November 19, 2025 guide to creating Skills gives this example:

```
curl -X POST "https://api.anthropic.com/v1/skills" \
  -H "x-api-key: $ANTHROPIC_API_KEY" \
  -H "anthropic-version: 2023-06-01" \
  -H "anthropic-beta: skills-2025-10-02" \
  -F "display_title=My Skill Name" \
  -F "files[]=@my-skill/SKILL.md;filename=my-skill/SKILL.md"
```

The request carries three headers: `x-api-key`, `anthropic-version: 2023-06-01` and the beta header `anthropic-beta: skills-2025-10-02`. Its two form fields are `display_title`, set here to "My Skill Name", and `files[]`, which points at `my-skill/SKILL.md`.